During a Zoho Books month-end close, Claude can see how many bank lines are uncategorised in each account but not the individual lines, which the connector offers no way to list. The month-end-prep skill of Anthropic's Small Business plugin therefore hands the work to the owner. Claude names the account, states the count, and explains that the coding comes before the close moves on. The owner does it inside Zoho Books under Banking → account → Uncategorized.